**Requests and frameworks that point to `aws-amplify`**

React, Next.js, Nuxt, Astro, SvelteKit, Vue and Vite all appear in the trigger list of a skill on the Claude marketplace. The same list includes the requests "host my app or site on AWS" and "deploy to AWS". These triggers are stated in the description of the `aws-amplify` skill, which is included in the AWS Amplify plugin.